To avoid maintenance, Sofia, a freelance designer, set her assistant's file-organizing helper to always take the newest release. She wonders whether that convenience has a cost.

It does. The helper is a local Model Context Protocol (MCP) server, an ordinary process on her laptop, and installing it as `latest` means that a compromised future release could walk onto her machine through an auto-update. She should pin it instead, which means installing one specific version.

Pinning creates an obligation of its own. When a security advisory lands for the version she pinned, the pin is what keeps her vulnerable, since the fix no longer arrives automatically. Sofia therefore pairs the pin with a deliberate update habit: she watches for advisories on the servers that she runs and moves to a newer version by her own decision.